An owner planning to have plugins scanned at install time, or to run the beta Claude Security, should check how the Claude Enterprise organization encrypts its data. With the organization's own key in place, Claude Security stays off no matter the settings, and the scanning setting can't be enabled, which means skills and plugins install unscanned. Both limits follow from customer-managed encryption keys (CMEK).